`next_page` and `page` handle pagination for List Tunnel Certificates (`GET /v1/tunnels/{tunnel_id}/certificates`) in the Claude API. The response field `next_page` holds the cursor for the next page, or null if there are no more results. The optional query parameter `page` is a string that takes an opaque cursor from a previous `list_tunnel_certificates` response. The Tunnels API is in research preview, requires the `anthropic-beta: mcp-tunnels-2026-06-22` header and may change without a deprecation period.